**`inferenceBedrockSsoRoleName`**

`inferenceBedrockSsoRoleName` (**AWS SSO role name**) is a string key in Claude Desktop on 3P, the third-party inference deployment of the app, available since version 1.6259.0. It names the IAM Identity Center permission set that lets users run Claude in the account set by `inferenceBedrockSsoAccountId`. For Bedrock, the permission set needs `bedrock:InvokeModel*`. For Claude Platform on AWS, it needs three permissions: `aws-external-anthropic:CreateInference`, `sts:GetWebIdentityToken` and `sts:TagGetWebIdentityToken`. The Bedrock Mantle provider ignores this key.